**Q: We get short bursts of 429s from the Claude API and I want to see when they hit. Does the Console show anything fine-grained enough?**

Look at the Usage page in the Claude Console. On May 22, 2025, Anthropic added two things there: minute-level and hour-level granularity for usage, and 429 error rates. A 429 is the API's `rate_limit_error`, so the finer time views help when spikes are brief. The same page gained more on September 5, 2025, when rate limit charts launched for monitoring API rate limit usage and caching rates over time.